**Which file changes after a Safety Case response is accepted?**

*Q: First week on our review team. I assumed the Safety Case JSON was written once and never touched again, so what am I supposed to watch after we answer?*

Watch that same file, because Anthropic does rewrite it. In Enterprise Frontier Safeguards (beta), each Safety Case, a request to investigate a set of messages, has a JSON file under `review-cases/` in your Case bucket (in a Google Cloud Storage bucket set up with the Console's Terraform file, under your organization ID folder). Once Anthropic reads a valid response file from your team, it rewrites the Safety Case file with `status.type` set to `closed`.

Fetch a fresh copy, then read `status.reason`. A `status.reason.type` of `responded` confirms receipt, while a `null` reason can appear even when Anthropic has your response.